Rightsholders whose concern arises under the EU AI Act Code of Practice have their own place to raise it with Anthropic, the company behind Claude. They go to Anthropic's EU point of contact page, which holds the Code of Practice complaints form. A complaint that a particular Claude user is infringing a copyright follows the infringement notice route, submitted by form or by mail.